**Meeting notes: planning the budget-compliance assistant**

*Goal.* The assistant checks the expenses of many employees in one pass. The team wants programmatic tool calling, in which Claude writes code that calls our tools from inside a code execution container and filters the results before they reach the context window.

*Item 1: which API.* One engineer proposed building on Managed Agents. The proposal was dropped because programmatic tool calling is not available there. The Messages API is the only API listed as offering the feature, so the assistant will send Messages API requests that include the code execution tool at version `code_execution_20260120` or later.

*Item 2: which model.* The prototype used Claude Mythos 5.1, and production runs on Claude Platform on AWS. These two choices conflict, because Claude Platform on AWS lists no Claude Mythos model for programmatic tool calling. Two options were recorded:

- Stay on Claude Platform on AWS and pick a listed Fable, Opus or Sonnet model, or Claude Haiku 5.5.
- Keep Mythos 5.1 and call the Messages API on the Claude API, Claude Models on Google Cloud (Anthropic managed), or Microsoft Foundry (hosted on Anthropic). The same three platforms list Mythos 5.2 and Mythos 5.

The team chose the first option and will evaluate Claude Opus 5.6 and Claude Sonnet 5.6.

*Item 3: data note for the service README.* The feature is built on code execution containers, and container data is kept for up to 30 days. For that reason it does not qualify for zero data retention.

*Actions.* Remove the Managed Agents spike from the backlog, rerun the prototype on both candidate models, and add the retention sentence to the README.